**Code review: a custom-tool loop for Claude Managed Agents**

The pull request handles a `find_notes` custom tool, a tool that the agent calls and our process runs against MongoDB, using the Anthropic Python SDK's beta surface. This is the loop after review:

```python
calls, responded = {}, set()
for ev in stream:
    if ev.type == "agent.custom_tool_use":
        calls[ev.id] = ev
    elif ev.type == "session.status_idle" and ev.stop_reason:
        if ev.stop_reason.type == "requires_action":
            for event_id in ev.stop_reason.event_ids:
                if event_id in responded:
                    continue
                call = calls[event_id]
                if call.name == "find_notes":
                    flt = {"tag": call.input["tag"]} if call.input.get("tag") else {}
                    result = {"notes": list(notes.find(flt, {"_id": 0}))}
                else:
                    result = {"error": "unknown"}
                client.beta.sessions.events.send(
                    session_id=session.id,
                    events=[{"type": "user.custom_tool_result",
                             "custom_tool_use_id": event_id,
                             "content": [{"type": "text", "text": json.dumps(result)}]}],
                )
                responded.add(event_id)
        elif ev.stop_reason.type == "end_turn":
            break
    elif ev.type == "session.status_terminated":
        break
```

**Projection.** The first draft called `notes.find(flt)`. Those documents include `_id`, a raw `ObjectId` that is not JSON-serializable, so `{"_id": 0}` was added.

**Result ID.** `custom_tool_use_id` carries the ID of the `agent.custom_tool_use` event being answered. The pending IDs arrive in `stop_reason.event_ids`, and `calls` maps each one back to its `name` and `input`.

**Duplicates and exits.** The `responded` set prevents a second answer to the same call. The draft stopped only on `end_turn`, so a break on `session.status_terminated` was added.

**Cleanup.** The draft left its resources behind. Follow the MongoDB Atlas cookbook (June 22, 2026), which waits for the session to reach idle status and then archives everything:

```python
client.beta.sessions.archive(session.id)
client.beta.environments.archive(env.id)
client.beta.agents.archive(agent.id)
```